**Porting a "still queued" check between languages**

Code that tests whether a sent Claude Managed Agents (beta) event is waiting behind earlier events has to change when it moves to another SDK. Python and Rust look for `None`, Ruby for `nil`, Java for `Optional.empty()`, and Go for `time.Time{}`; elsewhere the unset value is `null`. The field's spelling shifts as well, to `processedAt` in Java and PHP and to `ProcessedAt` in C# and Go. All of these refer to the processing timestamp named `processed_at`.